The default of `api.wif.audience` in the Helm chart for MCP tunnels on Claude Platform (research preview) is `api.anthropic.com`, written with no scheme. It has to agree with the audience on the federation rule that the setup component uses for its OIDC JWT exchange. For a rule configured with `https://api.anthropic.com`, set `api.wif.audience` to that same value.